**Q: I'd like our self-hosted Claude Managed Agents server to send a fixed token allowance for thinking on one model. Which fields do that?**

Use `thinking` and `thinking_budget` in that model's `models.settings` entry. The `thinking` field selects the mode that the server requests, and it takes one of two values, `enabled` or `adaptive`. The `thinking_budget` field is a number of tokens, and the server sends it with `thinking: enabled`, so that's the mode to choose for a fixed allowance. In this example, the model ID and the budget are placeholders for your own:

```yaml
models:
  settings:
    acme-sonnet:
      fast_supported: false
      thinking: enabled
      thinking_budget: 8000
```

Write the entry in the YAML settings file, since `models.settings` has no environment variable.